Mei, an automation engineer at a parcel carrier, has inherited a Zoom support account full of stored values with unclear names. She plans to list them, add a few, tidy the rest and organise the sets they are kept in. The Zoom Contact Center API provides variables and variable groups for this, each with a collection path and a path for one item.

```
/contact_center/variables
/contact_center/variables/{variableId}
/contact_center/variables/groups
/contact_center/variables/groups/{variableGroupId}
```

On `/contact_center/variables`, GET lists variables (operation ID `variables`) and POST creates one (`createVariable`). On the path with `{variableId}`, GET reads, PATCH updates and DELETE removes a variable. Groups repeat the pattern: GET and POST on `/contact_center/variables/groups`, then GET, PATCH or DELETE on the path with `{variableGroupId}`. Mei finds all of these in the endpoint inventory of the Zoom plugin in Anthropic's knowledge-work-plugins repository.